**When your Claude plugin already references an MCP server**

A developer might assume that submitting a plugin to Anthropic's directory takes care of the MCP server that the plugin points at. The reference inside the plugin does not remove the second submission. In the publish step for a Claude plugin, you submit the plugin, maintain its listing, and also submit its MCP server to the directory as a connector.